Before sending a very long prompt to Claude, a developer would rather learn its size up front than discover it from an overflow error. The model's context window has a fixed capacity, and input that exceeds it is refused by the Claude API on all models. An estimate of token usage, obtained ahead of the real request, shows whether the messages are likely to stay within that capacity. Claude Platform provides this estimate through the token counting API.